**What are Agent Skills in the Claude API, and can I bring my own?**

*I'm new to Claude Platform and keep seeing "Skills" mentioned. Are they just saved prompts? And am I stuck with whatever Anthropic ships?*

They are more than saved prompts. An Agent Skill is an organized folder that holds instructions, scripts, and resources, and it extends what Claude can do. The Claude API accepts two kinds. Pre-built Skills come from Anthropic, which maintains them, and their IDs are `pptx`, `xlsx`, `docx`, and `pdf`. Custom Skills are ones that you upload and manage yourself through the Skills API. So you are not limited to Anthropic's set: you can package your own instructions, scripts, and resources as a custom Skill and use it in Messages API requests.